The Zoom plugin's Rivet SDK runbook, found in the `anthropics/knowledge-work-plugins` repository, lists the credentials a `@zoom/rivet` integration needs in its second preflight step, "Confirm Required Credentials":

- `clientId` and `clientSecret` for each module's auth flow.
- `webhooksSecretToken` for webhook verification, which is required for receiver flows.
- `accountId` for S2S (server-to-server) modules.
- `redirectUri` and `stateStore` for User OAuth modules.

Only the first pair applies to every module's auth flow; the others depend on the kind of module or flow in use.